**Blocking some commands without removing Claude Code's Bash tool**

If the goal is to stop specific commands such as `git push`, denying the entire Bash tool goes too far, and on Windows with Git Bash installed it switches off the PowerShell tool as well. Edit the settings file or flag that holds the bare `Bash` deny entry and substitute scoped rules like `Bash(git push *)`. Bash then remains available to Claude. PowerShell needs one more step, either a scoped `PowerShell` permission rule or `CLAUDE_CODE_USE_POWERSHELL_TOOL=1`.